For an inventory of barred tools, a network administrator named Sofia wants the server address of each connector that staff can't ask for in claude.ai. The addresses she gets look cut short, and some are empty. She is reading `directory_connector.url` from `GET /v1/organizations/connector_request_blocks`, the List Connector Request Blocks endpoint in the beta Connectors API for Claude Enterprise organizations. That field holds only the origin of the server's URL, in the form scheme://host[:port], and never its path or query. It is null when the listing has no fixed URL, meaning it has none or one is chosen at enable time, and it is also null once the connector is delisted. Her inventory should record origins and allow for null. Each call needs `anthropic-beta: ce-connectors-2026-09-16`.